Ordinal is listed in the Claude marketplace as a connector, with the tagline "Create, schedule, and measure LinkedIn content for B2B teams." The listing describes Ordinal itself as "the LinkedIn-first social media platform for B2B teams," where B2B means business-to-business. The connector links Claude to that platform so that Claude can help with LinkedIn content at the writing, scheduling and measuring stages.